`sshConfigs`, `sshHostAllowlist` and `disableDesktopLocalSessions` are Claude Desktop's SSH-related settings keys, and they take effect from Claude Code's managed settings on each user's computer. If the computer has Claude Code's mobile device management (MDM) policy, the keys belong in that policy. On macOS the policy is the `com.anthropic.claudecode` managed preferences domain. On Windows it is the `HKLM\SOFTWARE\Policies\ClaudeCode` registry key. This placement applies to users who sign in to Desktop with a Claude account.